**Handover letter: the cost sync job**

Hello, and welcome to the job that copies Claude Enterprise Analytics API cost data into our warehouse. A few of its behaviors look odd until you know the reasons.

It overwrites recent days instead of adding to them. When a cost or usage report is grouped by `product`, anything not attributed to a known product comes back with `product: null`, and some usage and cost from the most recent hours can land there. A later data refresh assigns the product. If we merged a second pull into the first, the same cost could sit under both `null` and its real product and be counted twice.

Per-user figures for the latest hours may look thin. That recent usage and cost has no user, so `user_usage_report` and `user_cost_report` omit it. The later refresh assigns a user along with the product, if there is a user.

The job fixes its query before the first page and never edits it mid-run. On the cost and usage endpoints, each pagination cursor (the marker for the next page) is tied to the query that produced it. Change the date range, `order_by`, `group_by[]`, `products[]` or any filter while reusing a cursor, and the response is a 400 error. For a different query, begin at page one without a cursor.

Finally, it paces itself because we are not the only caller. The default limit of 60 requests per minute covers every endpoint in this API and the organization as a whole, whichever key is used. If the sync ever needs more room, our Anthropic account team is the contact for discussing an adjustment.